After an acquisition, a ferry operator and a coach-tour company each keep their own Anthropic organization, but only one AWS account survives. Both want their Claude safety data stored there.

Customer-owned storage in Enterprise Frontier Safeguards (EFS, in beta), which keeps Sealed Safety Data in a bucket you own, allows this. Give each organization its own bucket and its own KMS key, and deploy each bucket from its own stack or, with Terraform, its own folder.

Check who else has power in the shared account first. Anyone there who can create IAM roles, or who holds wide Amazon S3 and AWS KMS permissions, can read Transcripts and Safety Case files, delete files, and cut off Anthropic's access. Anthropic recommends a dedicated account holding only the one bucket.